**Docker requirement for the GitHub MCP server example**

Docker must be running on the machine for the Claude Cookbook example that connects a Claude Agent SDK agent to the official GitHub MCP (Model Context Protocol) server. The reason is that the server runs in a containerized environment for security and isolation. Install Docker Desktop from docker.com, make sure it is running (its icon appears in the system tray), and verify the installation in a terminal:

```
docker --version
```

If Docker won't start, check that virtualization is enabled in the BIOS.